While debugging a PHP app that digitizes handwritten ship passenger lists, a developer inspects the schema going out to Claude. He declared limits on each passenger's age, yet the field appears as a plain integer with the limits mentioned only in its description text.

Nothing is broken. He is using structured outputs, the Claude Platform feature that shapes a reply with a JSON schema, through this PHP SDK declaration:

```php
#[Constrained(minimum: 0, maximum: 150)]
public int $age;
```

The Claude API does not enforce that range. `minimum` and `maximum` are SDK-validated constraints, so the PHP SDK removes them from the sent schema and appends them to the description of `age`. The description is the only place where Claude sees 0 and 150. Once the response arrives, the SDK validates it against the range. His code should therefore treat an out-of-range age, such as 188 misread from faded ink, as something that SDK validation catches and the API does not block.